Three fixes are on the whiteboard at a used-car marketplace: swap the model, shorten the system prompt, trim the input. The agent's overnight pass through hundreds of vehicle history files produces thin summaries, and each engineer has a favorite theory about why.

None of the three should go first. The overnight pass is a workflow run, the background job created by dynamic workflows in Claude Managed Agents, in which an agent runs many agents in phases. It is enabled with `workflows: {type: "enabled"}` in the agent's `multiagent` setting. The agent writes the workflow behind each run, and a developer can read it.

Reading that workflow comes before changing anything, whether the goal is a cheaper run, a faster one or better results. The team opens the workflow the agent wrote for the vehicle files, sees how it organized the job, and only then chooses a change.